**Checking that a Console save turned Human Review off**

Up to 2 hours can pass before Anthropic Human Review is off for a workspace saved in the Claude Console with your own Google Cloud Storage bucket and the Enterprise Frontier Safeguards beta. A save that didn't take can be repeated on the Data retention page: clicking **Save** with no edits is the retry. Should that be impossible or ineffective, keep real traffic away until you have contacted the Anthropic account team. Success is the value **My organization**, shown on the Workspaces page in the workspace's side panel for **Case review by**.